# Retrospective: a log-only file trial that paused prompt checks

This illustrative review covers a Claude Enterprise team trialing file rules (beta) for Inference hooks, the feature that gates Claude on verdicts from an organization's AI security server.

**The choice.** The team had two options. Shadow mode, entered after noting the current **Mode**, would have stopped blocking prompts and tool calls too, because Inference hooks offer no shadow mode for files alone. The team wanted to keep enforcing prompts, so it stayed in its **Mode**, answered `allow` to each file frame, and logged the verdict it intended.

**What went wrong.** The new file handler failed repeatedly. In this trial style, failed file frames count toward the circuit breaker, and when it tripped, prompt checks stopped as well.

**Recovery.** The breaker's recovery checks send only a prompt, as does **Test connection**, and both run against **Prompt verdict timeout (ms)**. The handler's failure had also left the server unable to answer prompts, so the breaker stayed tripped until an Owner turned **Enforce verdicts** back on.

**A proposal the team rejected.** One engineer suggested turning off **Check prompts and tool calls** so the server could skip prompts entirely. That would not remove the need: even a files-only server must answer test and recovery prompts, and the prompt timeout stays editable with that switch off for this reason. It would also disable **Validate tool calls**, which works only while its parent switch is on and otherwise shows as off and locked. A similar dependency applies on the file side, where **Send file content** can be turned on only while **Check files** is on.